In a project with several files, or with files spread across directories, a prompt like "Review my helper file" leaves the location unstated. Rewriting it as "Can you check my utils/helpers.py file for any performance issues?" gives Claude both the directory and the file name. Spelling out file paths this way whenever they are needed is a best practice for `str_replace_based_edit_tool`, the text editor tool that the Claude API offers for viewing and modifying text files.